Structured outputs can be used through three Amazon Web Services offerings, and the status is stable on each: Amazon Bedrock, Amazon Bedrock (bedrock-runtime) and Claude Platform on AWS. The feature has Claude answer according to a JSON schema that accompanies the request, which helps with tasks like labeling feedback by category and sentiment for code to process.